The Zoom plugin's Video SDK Linux guide, kept in the anthropics/knowledge-work-plugins repository, gives a recommendation for each of the two GUI frameworks it compares. It says to choose Qt for cross-platform apps, modern C++ features and better tooling. It says to choose GTK for a native Linux look, a lightweight app and GNOME integration. The advice applies to Zoom Video SDK for Linux applications that need a graphical user interface.